**Q: The product-legal setup wants my past launch reviews, but they're scattered around and I can't dig them up today. What are my options?**

A: You have three: paste the contents, share a file path, or say "skip for now." The cold-start-interview skill in the product-legal plugin from Anthropic's claude-for-legal repository offers these for uploads such as seed launch review docs, PRDs and links to the tracker. If you skip, the gap is flagged in your configuration so you can fill it later.

The interview also shouldn't rush past you. For any question that needs a typed answer or an upload, the skill tells Claude to ask and then actually wait, without queuing the next question. Its suggested wording is "This one needs a typed answer — I'll wait."